**Order of setup for a Claude API federation rule**

Set up the federation issuer and the service account first, and create the rule afterward. A 400 error comes back from the Claude API if a new federation rule names an issuer or a target service account that does not yet exist in your organization. The workspace that the rule references gets validated too. All of these checks run on Create Federation Rule, `POST /v1/organizations/federation_rules`, where the issuer is given as `issuer_id` and the service account inside `target`.